Which role a content block sits under can decide whether the Claude API accepts a request. If a `user` message holds a `text` block whose `citations` are non-empty, or an `assistant` message directly holds a `document` block, the request fails validation and comes back as a 400. These two rules apply on API version `2026-10-21`.